**What is Pushwoosh ManyMoney? I saw it in the Claude marketplace.**

Pushwoosh ManyMoney is a plugin listed in the Claude marketplace that connects your AI client to your own Pushwoosh project. Once connected, you can plan, build, launch and analyze cross-channel messaging by writing prompts in natural language. Its listing sums up the purpose as letting you "build segments, presets, and customer journeys, diagnose delivery, and analyze campaign performance, right from your AI client." One limit applies to the word "launch": the listing says that sending live messages is intentionally not exposed, so the plugin does not send live messages itself.